**Installing the Anthropic Go SDK for OpenTelemetry**

`github.com/anthropics/anthropic-sdk-go/v2` is the module path of the Anthropic Go SDK. Fetch its latest version when setting up OpenTelemetry tracing:

```bash
go get github.com/anthropics/anthropic-sdk-go/v2@latest
```

An application that doesn't use the OpenTelemetry SDK yet should also install it with a console exporter, the component that prints spans (records of traced operations) to the console:

```bash
go get go.opentelemetry.io/otel/sdk go.opentelemetry.io/otel/exporters/stdout/stdouttrace
```